A staff accountant opens a drafted rule and finds each ledger account written as a bare identifier. She asks what the platform actually receives. With the tres-erp-rule-suggestions skill in the TRES Finance plugin for Claude Code, the draft lives in `rules.json`, and the skill maps it to the `upsertRule` input when applying it on Tres Finance.

In that mapping, `accounts.inventory_account: "uuid"` becomes an object under `accounts.inventory`, with its name and type enriched from `erp.allAccounts`:

```json
"inventory": {"name": "Digital Assets", "value": "uuid", "type": "asset"}
```

The same enrichment applies to every other account field, and each gets a shorter key. `income_account` becomes `income`, `expense_account` becomes `expense`, `fee_account` becomes `fee`, `gain_account` becomes `gain`, `loss_account` becomes `loss`, and `unrealized_gain_loss_account` becomes `unrealizedGainLoss`. The original identifier ends up in `value`.